At a veterinary clinic, the receptionist reports that Claude couldn't look up appointments and had no reason to offer. Hannah, the contractor who wrote the clinic's MCP server in Python, reads the conversation and finds only a bare line saying the tool failed. She had handled the failures she anticipated, so this was one she hadn't foreseen.

The place to look is the MCP server's log. With version 2 of the MCP Python SDK, exceptions that a tool doesn't catch are written to that log so the developer can track down the cause. Claude gets no explanation for such an exception, which is why the conversation shows so little.

If the log reveals something Hannah now expects to recur, such as a timeout, she can catch it and raise `ToolError`, the exception that sends her own message to Claude.